Forty messages into debugging an outage, an engineer asks the on-call assistant to look at the monitoring system. That system exposes its tools through an MCP server, which wasn't connected when the conversation began. Restarting would throw away Claude's reasoning so far, and on models with preserved thinking, altering `tools` can make that reasoning invalid.

The Claude API's MCP connector supports joining a server late, as a beta. Define the server's `mcp_toolset` in a `tool_addition` block of a `role: "system"` message, added at the end of the conversation after the newest user message and kept there afterward.

The request needs two beta headers. One is `inline-tools-2026-09-15`. The other is either `mcp-client-2026-09-15` or `mcp-client-2026-11-21`. Platform support should be checked before relying on this, since not every platform takes `inline-tools-2026-09-15`.